**Q: If our assignment clause is airtight, we own copyright in everything the contractor delivers, even the parts they generated with AI. Correct?**

Not necessarily. The `ip-clause-review` skill in Anthropic's claude-for-legal `ip-legal` plugin points out that an assignment clause can only convey rights that exist. It says *Thaler v. Perlmutter* and the Copyright Office's 2023 AI registration guidance suggest that AI-generated works without any human authorship may not be copyrightable. The skill hedges this deliberately: the boundaries remain unclear and the area is evolving. Its conclusion is that if a contractor uses AI for substantial portions of the deliverables, the copyright status of those portions is uncertain. Good drafting of the assignment does not remove that uncertainty, because there may be no copyright in those portions for the clause to transfer.